Every Monday, a developer at a museum audio-guide company copies Claude spending figures into a spreadsheet for the director. He decides to automate it and finds two APIs with nearly the same name.

The one to use for tracking an organization's usage and costs is the Usage and Cost Analytics API. Its endpoints are `/v1/organizations/analytics/usage` and `/v1/organizations/analytics/cost`, and it is in beta. The other, the Usage and Cost API, without "Analytics" in its name, is the legacy API for the same kind of data. A new weekly report should therefore start from the Analytics one, with the beta status kept in mind.

If the company's organization is Claude Enterprise (claude.ai), the key matters too: a Claude Enterprise organization calls the Usage and Cost Analytics API with a key that has the `read:analytics` scope.